**On Java SDK 2.59.0, what does `client.beta().skills()` give me that `client.skills()` doesn't?**

The response shapes are the same; the differences are type names and beta opt-in. From Anthropic's Java SDK 2.59.0 (and Python 1.2.0, TypeScript 0.122.0, Go 1.68.0, PHP 0.45.0, Ruby 1.67.0, C# 12.44.0), the beta Skills namespace no longer sends `skills-2025-10-02`. Its types are `BetaSkill`, `BetaSkillVersion`, `BetaDeletedSkill`, and `BetaDeletedSkillVersion`. PHP is the exception for the two version types, which it calls `SkillVersion` and `DeletedSkillVersion`.

The namespace also takes beta names for Skills features that are in beta. Java passes them with `.addBeta()`. Elsewhere the option is `betas`, spelled `Betas` in C# and Go and `.add_beta()` in Rust.